**Q:** As I remember it, Anthropic's usage endpoint filters by model and workspace and nothing else. I was planning to post-process everything myself. Still accurate?

**A:** No, the list is longer. On `/v1/organizations/usage_report/messages` you can filter by seven dimensions: API key, workspace, model, service tier, context window, data residency and speed. Each of those also works for grouping. A filter narrows the report to matching usage, while grouping splits the results along the dimension, so much of your post-processing can move into the request.

That endpoint is part of the legacy Usage and Cost API, which is supported for Claude Console organizations and requires Admin API credentials. The Usage and Cost Analytics API, in beta and recommended for new integrations, offers more grouping and filtering dimensions still.